Claude Opus 4.5 carries the status Deprecated, which means it is retiring soon. It can be addressed by the alias `claude-opus-4-5` or the full ID `claude-opus-4-5-20251101`. Retirement is set for Jan 22, 2027 on the Claude API, Claude Platform on AWS, Claude Models on Google Cloud (Anthropic managed) and Microsoft Foundry. Amazon Bedrock and Claude Models on Google Cloud (Google managed) keep separate schedules.